**Turning on fast mode: does zero data retention still apply?**

*I assume `speed: "fast"` goes through some separate pipeline with its own retention rules. True?*

No. Fast mode uses the same Claude Messages API endpoint with faster inference, and zero data retention (ZDR) applies whatever the speed setting. It is fully eligible for Legacy ZDR, Enterprise Frontier Safeguards ZDR (EFS ZDR, in beta, `api.anthropic.com` only) and HIPAA readiness.

The same holds in the Messages API for citations, `effort`, data residency (`inference_geo`), the `search_results` source, token counting (`/v1/messages/count_tokens`) and mid-conversation `role: "system"` messages, which leave nothing stored server-side after the response.

Under Legacy ZDR, a Covered Model (one that otherwise requires 30-day retention) gets this eligibility only if your organization qualifies to use that model under the arrangement.